**Q: I'm new to Terraform. What's the smallest block I can write to create an MCP tunnel with the Anthropic provider, and which fields do I have to fill in?**

None of the fields are mandatory. The `anthropic_beta_tunnel` resource, which manages an MCP tunnel that lets Anthropic reach MCP servers inside a private network, has no required arguments. It accepts three optional ones: `betas`, `deletion_protection` and `display_name`. A small configuration that only gives the tunnel a readable name looks like this:

```terraform
resource "anthropic_beta_tunnel" "example_beta_tunnel" {
  display_name = "Internal MCP servers"
}
```

Here `example_beta_tunnel` and `"Internal MCP servers"` are example values that you replace with your own. Choose the display name with care, because changing `display_name` later replaces the tunnel.